**Q: I run an engineering org and figured this control-band monitoring is only for error rates and outages. Our problem is that pull requests seem to be taking gradually longer. Not applicable?**

It applies. The monitoring harness in Stage 6 (Maintain) of the AI-native SDLC playbook works for process metrics as well as production ones, and PR cycle time is its example. When PR cycle time trips a drift rule, Claude writes a report for engineering leadership.

Drift rules suit your case because they catch a slow change that may never cross 3σ, three standard deviations above the mean. The Western Electric rules flag four of the last five readings above 1σ, or eight in a row above the mean. A drift rule counts as 2σ, the tier at which Claude is invoked read-only to diagnose.